**Visibility rules in *Use the console on your server***

*Use the console on your server* is the Claude Platform guide to the console that runs on a self-hosted Claude Managed Agents server. One of its topics is who sees what in that console, and it also covers setting up sign-in. Teams adopting risk detection, the daily review in which Claude flags risky agent sessions, are pointed to this guide as a next step, since a check can be started from the console.